Searching a `new_tab` call for an identifier to use, the developer of a used-car research tool finds nothing: the call from `claude-sonnet-5-6` has an empty input. Where do tab names come from?

They come from the application. With the browser use tool (`browser_toolset_20260801`), the code running the browser assigns each `tab_id` and reports it in the `browser_state` block that describes open tabs. Any stable string is acceptable. The page identifier from the automation library works, and so does a counter that yields `tab-1`, `tab-2`, and so on.

One condition applies: a `tab_id` must not be reused while a tab with that identifier is still listed as open in an earlier result. A counter that only ever increases during the conversation satisfies this, since each dealership page gets a fresh value.